`ant beta:vaults:credentials mcp-oauth-validate` checks the Sentry credential that the Sentry autofix quickstart keeps in its Anthropic vault. It needs the vault ID, found in `claude-lock.json` under `./agents/issue-fixer/vault.yaml`, and the credential ID, which the `list` command shows:

```bash
ant beta:vaults:credentials list --vault-id <vault-id>      # find the credential ID
ant beta:vaults:credentials mcp-oauth-validate \
  --vault-id <vault-id> --credential-id <credential-id>
```

The status is `valid`, `invalid` or `unknown`, reported with the failing refresh or MCP step. The quickstart's `sentry-login` script runs this probe immediately after storing the credential and prints `credential: validation status <status>`.